To decide which issues match a filter in the Canopy project management app, a query string is tokenized, turned into an abstract syntax tree (AST), and then checked against each issue object by evaluating that tree. Queries may contain field comparisons, the operators AND, OR and NOT, parentheses, absolute dates, and relative dates like `-7d` or `today`. Either an existing parsing library or a simple recursive descent parser may do the work. This is the filter query parsing guidance of the Canopy build plan in Anthropic's archived riv2025-long-horizon-coding-agent-demo repository.